Before a weekly check-in, a program coordinator wants the open tasks on the API migration and, separately, whatever is assigned to him. The search-strategy skill in Anthropic's enterprise-search plugin handles this with a task search in ~~project tracker, the placeholder for the connected task tool:

```
text: "API migration"
workspace: [workspace_id]
completed: false  (for status queries)
assignee_any: "me"  (for "my tasks" queries)
```

The `text` and `workspace` parameters form the search. `completed: false` is added for status queries, and `assignee_any: "me"` for "my tasks" queries. Filters are translated as well. A filter such as `from:sarah` maps to `assignee_any` or `created_by_any`. `after:2025-01-01` becomes `modified_on_after: "2025-01-01"`, and `type:milestone` becomes `resource_subtype: "milestone"`.